**What a session's file list contains**

The session file list on a self-hosted Claude Managed Agents server (Files API, in preview) holds the agent's outputs and also your own uploads. Uploads can't be downloaded, so check `downloadable` first. Names in the list can repeat, which is why each output is saved under its file ID. This Python SDK example shows the relevant fields:

```python
betas = ["managed-agents-2026-04-01", "self-hosted-files-2026-12-09"]
for file in client.beta.files.list(scope_id=session_id, betas=betas):
    print(file.id, file.filename, file.downloadable)
```